3Pillar Global holds the Select tier among service partners on the Claude Marketplace. It provides technology consulting and full-lifecycle software development to high-growth companies. According to its listing, 3Pillar Global works "at the intersection of product engineering and cognitive computing" to deliver intelligent software, data and AI, and cloud solutions.